# Timeline: One Build in the Long-Horizon Coding Agent Demo

Anthropic's `riv2025-long-horizon-coding-agent-demo` repository holds an autonomous agent that builds web applications from GitHub issues. It was built for the AWS re:Invent 2025 demo, is now archived and is no longer maintained. A single build moves through the following stages.

**1. Detection.** The GitHub Actions workflow `issue-poller.yml` runs on a cron schedule and notices an issue that carries a 🚀 reaction.

**2. Dispatch.** A second workflow, `agent-builder.yml`, calls AWS Bedrock AgentCore by way of the script `invoke_agent.py`. The JSON payload that it sends has the issue number, the title, the body and a session ID.

**3. Container setup.** Inside the container, `bedrock_entrypoint.py` starts. It retrieves the GitHub token from AWS Secrets Manager, clones the harness repo (the codebase that runs the agent), sets up SSH and installs a post-commit git hook.

**4. Agent loop.** Control passes to `claude_code.py`, which loads `BUILD_PLAN.md` together with the system prompts. It sends the first message to Claude through the Claude Agent SDK and then processes tool calls in an async loop.

**5. Commits and previews.** The agent clones the base branch `main`, checks out `agent-runtime` and commits its generated code there. After each commit the hook pushes to `agent-runtime` automatically, the push triggers `deploy-preview.yml`, and CloudFront updates. Running `make reset` wipes this branch.

**6. Completion.** The agent finishes by printing "🎉 implementation complete". Once `claude_code.py` detects that signal, `bedrock_entrypoint.py` posts to the GitHub issue, marks it complete and closes it.